A project that nobody has opened for a long time can still keep its chats and tasks in Claude Desktop on third-party (3P) 20.10192.0 or later, despite a retention period for idle sessions. One cause is a reminder: a user's reminder on a project thread protects the sessions until a full period has elapsed after the reminder's time, and from version 20.12914.0 so does one that Claude set in a project task. Another cause is a scheduled task in the project that is turned on. That second protection doesn't apply when `scheduledTasksEnabled` is `false`.